**Is the RBAC group default for Claude Code managed settings reached through `rbac_groups()` with some special ID? I'm writing this in Rust.**

It has its own resource and its own path. In the Anthropic Rust SDK, use the beta resource `client.beta().organization().claude_code().managed_settings().rbac_group_default()`, whose endpoint is `/v1/organizations/claude_code/managed_settings/rbac_group_default`, with no group ID in the path.

Two methods are available. `retrieve(RbacGroupDefaultRetrieveParams)` reads the default with `GET`, and `update(RbacGroupDefaultUpdateParams)` changes it with `POST`. The write method here is called `update`, unlike `rbac_groups()`, which writes with `set`. Both `rbac_group_default()` methods return `BetaClaudeCodeRbacGroupDefaultManagedSettings`.